No expiration date ends the life of the key that a Claude Enterprise organization uses for the Admin API, and restricting network addresses doesn't add one. IP allowlisting, in beta, governs the location a key is used from and not its duration. An Enterprise Admin API key is therefore a non-expiring credential whether or not the allowlist is on.